**Do hooks from the Enterprise Admin Console also cover people using Claude Desktop?**

*Some of our developers never open a terminal.*

Partly. On Claude Desktop 19.56994.0 or later, the Claude Code hooks you set in the console run in Code sessions on the developer's own computer. They don't run in SSH sessions, WSL sessions, tasks, or chats.

There's an extra condition on computers that have Claude Code managed settings. There, your hooks run in Code sessions only when those settings include this entry:

```json
"parentSettingsBehavior": "merge"
```

The same managed settings also must not set `allowManagedHooksOnly` to `true`. If either condition fails on such a computer, Code sessions run without your console hooks.